Two teams at a hotel chain need the same room-inventory MCP server, which runs in a private Kubernetes cluster. One team builds a concierge as a Managed Agent, while the other sends Messages API requests from its booking backend. The platform engineer wonders whether each needs its own way in.

MCP tunnels on Claude Platform cover both cases: an upstream MCP server (the server behind the tunnel) can be attached to a Managed Agent or to a Messages API request. Tunnels are in research preview, so access must be requested first at https://claude.com/form/mcp-tunnels.

After the Anthropic Helm chart installs the tunnel stack, either team uses this URL form in its session or request:

```text
https://<route>.<your-tunnel-domain>/<path>
```

Here `<route>` is a key from `gateway.config.routes`, and `<path>` is wherever the inventory server serves. That server must be running and reachable from the cluster at its configured route address.